**User Profiles in the Anthropic Go SDK**

User Profiles became generally available in version 1.83.0 of the Anthropic Go SDK on 2026-10-20. Related additions followed:

- 1.84.0 (2026-10-20) added org webhook endpoints and user profile enforcement events.
- 2.1.0 (2026-10-21) added enforcement status, actions and a filter to user profiles.
- 2.4.0 (2026-10-26) added `user_profile_id` to External Keys and Workspaces.
- 2.8.0 (2026-11-09) added the `user_profile.program_status_updated` webhook event, which organization webhook endpoints accept.